**Which Claude Cowork feature was retired?**

Someone who remembers sending Claude a message from a phone and having it work on their computer, and who wonders what became of that feature, is thinking of Dispatch. Anthropic offered it as a limited beta associated with Claude Cowork and has since retired it. Because of the retirement, Dispatch is not something to recommend for new work. The support article "What happened to Dispatch in Claude Cowork" describes where to work next.